Bad tool input can fail in two ways when eager input streaming is on in the Claude TypeScript SDK's beta tool runner. Input may parse once its block closes yet have missing or mistyped fields. The runner catches that by checking the `inputSchema` of a `betaZodTool`, and the tool's `run()` function is not invoked. Input may also be JSON the SDK cannot parse, in which case the runner's iteration rejects and the surrounding `for await` throws.

```typescript
const getWeather = betaZodTool({
  name: "get_weather",
  description: "Get current weather for a location",
  inputSchema: z.object({ location: z.string() }), // checked before run()
  run: async ({ location }) => `Sunny in ${location}`,
  eager_input_streaming: true, // option on SDK 0.136.0 and later
});
```